A student evaluating agent frameworks over a weekend has a MongoDB Atlas cluster but no account with any embedding service. He wonders whether he must sign up for one just to try semantic search on sample data.

He can skip that step with the Claude Cookbook recipe "Fraud Review Agent with MongoDB Atlas and Claude Managed Agents". Its seed fixture, loaded from `example_data/mongodb_on_cma/`, already contains precomputed embeddings, so seeding the collection and building the indexes need no embedding provider key:

```python
docs = prepare_seed(load_seed(), now=datetime.now(UTC))
count = seed_collection(coll, docs)
ensure_indexes(coll, dim=EMBED_DIM)
```

These Python helpers come with the recipe, and its run seeded 20 transactions. He still needs `MONGO_URI` set for the cluster connection. The recipe's vector search example reuses a stored document's embedding as the query, so that demonstration makes no embedding API call either.